**Q: Sentry triage quickstart for Claude Managed Agents: where are the agent, environment and vault defined, and what creates them?**

Each one is a file for `ant apply`, the `ant` CLI command that creates resources from files. In `managed-agents/sentry` of the anthropics/claude-quickstarts repository they are:

- `agents/sentry-triage.md` for the agent
- `environments/sentry-triage.yaml` for the environment
- `vaults/sentry-triage.yaml` for the vault

The script that drives them is `agents/setup.sh`. It records the Sentry organization and project slugs, runs `ant apply`, and then creates the OAuth credential, but only if the vault has none. On re-runs it also syncs the deployment, meaning the scheduled job that starts the agent's sessions.

```bash
./agents/setup.sh --org <org-slug> --project <project-slug>
```